Prompt caching stores prompt prefixes in a cache on Claude Platform, with two results: lower cost and lower latency. It is a separate feature from context editing, the beta capability that clears selected tool results and thinking blocks from conversation history through `context_management` on `/v1/messages`. The two are not independent, however. Context editing interacts with the prompt cache, so an application that uses both features should learn how that interaction works.